A bookstore's recommendation bot is being retired, and its developer wants Anthropic disconnected from the S3 bucket without losing the bucket itself. For an Enterprise Frontier Safeguards (EFS) setup, he first reads "Stop using your bucket" in Anthropic's documentation, then removes only the seven IAM roles and their policies:

```bash
AWS_REGION=us-east-1 terraform destroy "-target=aws_iam_role.anthropic" \
  "-target=aws_iam_role.transcripts_and_review" \
  -var "bucket_name=<bucket name>" -var "organization_id=<organization id>" \
  -var "region=us-east-1"
```

The command takes the original values and region, so us-east-1 changes if he applied elsewhere, and `user_profile_id` is passed if he applied with it. Terraform's warnings about `-target` are expected.

The bucket, its lifecycle rules and the KMS key remain. Transcripts and review files therefore keep expiring, while retained data stays until he deletes it. A later `terraform apply` with the same values creates the roles again.